Does a platform need to apply for webhook access before it can follow customer status changes in Enterprise Frontier Safeguards (EFS)? Usually not, provided its organization is approved to offer EFS, though organization webhooks are limited to Claude Platform. The platform can set up the subscription from either side. In the Claude Console it subscribes its endpoint to **Program status updated**. Through the API it adds `user_profile.program_status_updated` to the `enabled_events` list, written `enabledEvents` in Java and PHP and `EnabledEvents` in C# and Go.